Only a memory store that belongs to both the caller's organization and the caller's workspace can be attached to a Managed Agents session through the beta Claude API; a store from elsewhere does not meet the requirement. Once attached, the store shows up among the session object's `resources` as a `memory_store` entry, and the `memstore_...` ID that says which store it is appears in the `memory_store_id` field.